**Saving the value that verifies webhook signatures**

Listing or getting a Claude API organization webhook endpoint (beta) won't return the secret used to check delivery signatures. It appears in just two responses: the one for creating the endpoint and the one for replacing the secret. Put it in secure storage when either response arrives. You can recognize it by the `whsec_` prefix, in the field named `signing_secret`.